Helping people manage and grow what they have built, and not only build it, was the aim a vibe-coding company stated for its platform in Anthropic's July 15, 2026 customer story. The company was Base44, whose goals for the platform advanced along with Claude model capabilities. By then it had publicly released Base44 Superagents, which run workflows around users' apps.